# Claude Tag in Slack: Questions From New Team Members

**What happens after I tag Claude in a channel?**
The task begins in your Slack workspace, either from a tag or when a scheduled task starts. Claude then works in a sandbox, an isolated environment built for that thread, with each thread getting its own. There it reads files, writes documents and runs code. The finished result comes back to the thread, posted as Claude.

**Will it use my claude.ai connectors for a channel task?**
Only with your permission. In channels Claude normally acts through its own service accounts, but for a task you hand it there, it can also use your personal claude.ai connectors once you allow that.

**I asked for a pull request in a one-to-one DM. Why isn't my name on it?**
Pull requests that Claude Tag opens are authored by the Claude GitHub App whether the request came from a DM or a channel. What changes in a DM is reach: for a user with a connected Claude account, the session runs on that user's claude.ai account and can work only with repositories connected there.

**Can I change how Claude behaves in our channel by changing its accounts?**
No. Its identity, meaning the accounts it acts under, is one piece of configuration. Its conduct in a channel comes from standing custom instructions, plugins and channel memory, which are set up separately. To adjust its standing instructions, look at custom instructions rather than the service accounts an organization Owner provisioned.